The `id` of an item returned by `anthropic_beta_claude_tag_slack_channels`, a data source of the Anthropic Terraform provider, is the Claude Tag channel's identifier and starts with `slch_`. It does not change for as long as the channel is set up, with one exception: a channel that is not configured can get a new one. A channel that is removed and set up again also receives a new `id`. The old identifier keeps returning 404, and the new one is found by looking the channel up by its Slack identifiers.